**An evaluation refused on an old build machine**

Samir develops a Claude Code plugin and runs its evaluation on an aging build server. After an update, the run is refused with a message about git, although nothing in his plugin changed.

The cause is a change in Claude Code 2.1.283 to this command:

```bash
claude plugin eval
```

When git is installed, the command now requires git 2.31 or later. A run on an older git is refused, and the refusal message names the version.

The requirement is conditional: it applies when git is installed on the machine. Samir's server does have git, in a release older than 2.31, so he upgrades it to 2.31 or later and runs `claude plugin eval` again.